Marcus maintains a nightly reporting job at a media company, and the job already holds an Admin API key for his Anthropic organization. He adds a step that should pull the organization's federated access rules, reuses the same key, and can't get the list.

The credential is the problem. List Federation Rules, `GET /v1/organizations/federation_rules` in the Claude API, does not accept Admin API keys. It requires an OAuth access token with the `org:admin` scope. Marcus can get such a token by running `ant auth login --scope org:admin`, or from a workload identity federation rule. He then sends it as a bearer token in the `Authorization` header. Checking the key for typos or issuing a fresh Admin API key will not help, since that kind of credential is excluded for this endpoint.